**Carrying effort, speed and tool choices to another model**

An effort level, a fast mode setting and async tools chosen for the first Claude model may not suit the one that takes over after a refusal. In a retry that you build yourself, confirm that the replacement supports async tools, and pick an effort level from its own set for `output_config.effort`. Without fast mode on the replacement, remove `speed: "fast"`; with it, the field may remain. Finally, put the replacement's ID in `model`, using the form that your platform gives it.